An associate in her first month has drafted the front page of a report on a stock that her firm is covering for the first time, and she headed it "Company Update". Task 5 of the initiating-coverage skill, in the equity-research plugin of Anthropic's anthropics/financial-services repository, rules that header out. It calls page 1, the Investment Summary, the most important page and lists seven things that it must have. The header reads "INITIATING COVERAGE". The title focuses on the thesis, as in the example "AI Platform Leader Positioned for 40% CAGR". A rating box appears, along with research analyst information with credentials. A stock price performance chart is Figure 1. Then come 3-4 detailed investment bullets and a financial summary table. She changes the header and checks her page against the other six items.